# Worked example: approving GitHub and URL marketplaces in Claude Code

Acme Corp has three plugin marketplaces for Claude Code. Two live in GitHub repositories and one is a `marketplace.json` file on a web server. The administrator writes the managed-only allowlist `strictKnownMarketplaces` in `managed-settings.json`:

```json
{
  "strictKnownMarketplaces": [
    { "source": "github", "repo": "acme-corp/approved-plugins" },
    { "source": "github", "repo": "acme-corp/security-tools", "ref": "v2.0" },
    { "source": "url", "url": "https://plugins.example.com/marketplace.json" }
  ]
}
```

**The GitHub entries.** `repo` is the one field a `github` entry must have. The second entry adds `ref`, which accepts a branch, tag, or commit SHA and here pins `v2.0`. A `path` field can also state where the marketplace file sits in the repository:

```json
{ "source": "github", "repo": "acme-corp/plugins", "ref": "main", "path": ".claude-plugin/marketplace.json" }
```

A `git` entry takes the same `ref` and `path` fields but requires `url` in place of `repo`.

**The URL entry.** It requires `url`. Acme's server asks for authentication, so the administrator sets the `headers` field in that marketplace's `source` object under `extraKnownMarketplaces`, the key that pre-registers marketplaces.

**A problem appears.** The hosted marketplace points to its plugins with relative paths. For a URL marketplace, Claude Code downloads the `marketplace.json` file alone and does not fetch plugin files by relative path from that server. Acme has two fixes. It can switch each plugin to another plugin source, such as an archive URL, which may be on the same host. It can also move the marketplace into a Git repository, which is the recommended home for plugins with relative paths.